**What a new default model reaches**

A help-desk lead at an accounting firm is drafting a staff notice. The firm is about to switch the model that conversations start on in Claude Desktop on third-party (3P). Some colleagues picked a favorite model months ago, several use Claude inside Microsoft 365, and two developers run Claude Code from a terminal. She needs to know who will notice.

The setting being changed is `defaultModel`, the key in Claude Desktop 20.24353.0 or later that names the default model when `inferenceModels` is unset. A change to it can replace users' earlier choices of model once, so her notice should warn that a previously chosen model may be swapped for the new default. The key doesn't apply to the Claude add-in for Microsoft 365 or to Claude Code in a terminal, so this change doesn't set the model in either place.